The Attentive MCP server, which connects an Attentive account to Claude and other AI assistants, has a reporting feature. It lets users query the performance of campaigns and of journeys. The queries use the metrics available for the user's account. Reporting is one of six key feature areas in the Claude marketplace listing, alongside campaigns, journeys, segments, email design and copy generation.